For a podcast studio's internal script, a developer wants show notes to print in the terminal while Claude composes them, and then needs the finished arguments as one object.

Fine-grained tool streaming in the Anthropic Python SDK covers both needs. The tool definition gains `"eager_input_streaming": True` beside `name`, `description` and `input_schema`. Inside the stream, events of type `input_json` carry fragments in `event.partial_json`. After the loop, `stream.get_final_message()` returns a message whose `tool_use` blocks hold the complete input in `block.input`.

```python
client = anthropic.Anthropic()

with client.messages.stream(
    max_tokens=65536,
    model="claude-opus-5-6",
    tools=[
        {
            "name": "save_notes",
            "description": "Save show notes",
            "eager_input_streaming": True,
            "input_schema": {
                "type": "object",
                "properties": {"notes": {"type": "string"}},
                "required": ["notes"],
            },
        }
    ],
    messages=[{"role": "user", "content": "Write and save show notes on beekeeping."}],
) as stream:
    for event in stream:
        if event.type == "input_json":
            print(event.partial_json, end="", flush=True)
    final_message = stream.get_final_message()

for block in final_message.content:
    if block.type == "tool_use":
        print(block.input)
```

The API doesn't validate these fragments, so the input may be invalid JSON or cut short by a `max_tokens` stop.